**A 429 from the Claude Messages API always means I'm sending requests too fast, doesn't it?**

Not always. Hitting a rate limit produces a 429 `rate_limit_error`, but so does reaching your monthly spend cap. The status and `type` are identical in the two cases. On the Messages API, the spend-cap response adds an error code in a `details` object inside `error`:

```json
{
  "type": "error",
  "error": {
    "type": "rate_limit_error",
    "message": "You have reached your API usage limits: ...",
    "details": { "error_code": "enforced_spend_limit_reached" }
  },
  "request_id": "req_018EeWyXxfu5pfWkrYcMdjWG"
}
```

Check whether `error.details.error_code` equals `enforced_spend_limit_reached`. If it does, the spend cap caused the 429, and slowing down won't clear it.